# Decision guide: where to watch an MCP App render

An MCP App is interactive UI that an MCP server displays in a Claude conversation. One constraint shapes the choice of route. Whenever a server is added by its URL, on claude.ai or in the Claude desktop app, the connection comes from Anthropic's infrastructure over the internet, which puts a `localhost` address out of reach.

| Your goal | Route | Hosting needed |
|---|---|---|
| See a finished MCP App working | Run an MCP Apps SDK example server locally in Claude Desktop | None |
| Iterate on your own UI | Expose your local server through a tunnel and add it by URL | A tunnel |
| Let other people use your UI | Host the server with authentication and add it by URL | A public HTTPS URL |

**Choose an SDK example** when you only want to look at a working UI. The example server connects through the desktop app's configuration file, so there is nothing to host.

**Choose a tunnel or public URL** when the UI under test is your own. Add the server by URL as a custom connector, turn the connector on in a chat, and ask Claude to use the tool. With Claude's JavaScript quickstart server and its `roll_dice` tool, that means asking Claude to roll dice.

**Add authentication first** if others will use the server. The quickstart server, as written, lets anyone who can reach it call its tools.

**Set `ui.domain`** if the UI runs an OAuth flow of its own. The setting lets conversations in Claude share one sandbox origin, and a UI with its own OAuth flow needs that shared origin.